# Delete, remove, archive, activate, sign out: action verbs in the beta organization API

The beta organization resources of the Anthropic Python SDK, found under `client.beta.organization`, use different method names for ending or changing the state of a resource. The names map onto two HTTP patterns.

## DELETE on the resource path

Three methods covered here send DELETE, and each returns a dedicated response type instead of the resource's ordinary type.

| Method | Path | Returns |
|---|---|---|
| `external_storage.delete(external_storage_id)` | /v1/organizations/external_storage/{external_storage_id} | `BetaDeletedExternalStorage` |
| `users.remove(user_id)` | /v1/organizations/users/{user_id} | `UserRemoveResponse` |
| `workspaces.members.remove(user_id, *, workspace_id)` | /v1/organizations/workspaces/{workspace_id}/members/{user_id} | `MemberRemoveResponse` |

The last path, which identifies a single workspace member, also serves `workspaces.members.retrieve(user_id, *, workspace_id)` over GET and `workspaces.members.update(user_id, *, workspace_id, **params)` over POST. Those two return `BetaWorkspaceMember`.

## POST on an action suffix

Other methods append the action's name to the resource path, send POST, and return the resource type itself.

- `workspaces.archive(workspace_id)` goes to /v1/organizations/workspaces/{workspace_id}/archive and returns `BetaWorkspace`. Archive is the method to look for here, since the workspaces resource offers no delete method.
- `users.sign_out(user_id)` goes to /v1/organizations/users/{user_id}/sign_out and returns `BetaOrganizationUser`. It signs the user out, which is a different operation from `users.remove`.
- `external_storage.activate(external_storage_id)` goes to /v1/organizations/external_storage/{external_storage_id}/activate and returns `BetaExternalStorage`. Activation is its own call, separate from `external_storage.create`.

A wrapper that handles these results generically has to account for the split: the POST actions return the same type as the matching `retrieve` call, while the DELETE methods return something else.